Forty tool definitions sit in a design document, and none of the agent exists yet. The developer at a weather-data startup is trying to foresee every operation that an agent on the Claude API might need for downloading, cleaning and publishing station readings.

A simpler rule of thumb applies: start with bash for breadth, then promote an action to a dedicated tool when you need to gate, render, audit or parallelize it. Bash lets Claude perform almost any action, but the harness, the code that handles Claude's tool calls, gets only an opaque command string. A dedicated tool gives it a hook with typed arguments. The developer ships with bash and promotes four actions as needs appear. Deleting readings is gated behind confirmation, clarifying questions render as a dialog, publishing is audited, and read-only searches are marked parallel-safe. Everything else stays in bash.